The request was small: add a "notes" field to the booking form of a dog-grooming appointment app. The coding agent, running on Claude Opus 4.6, returned three new files, a generic field factory, and a configuration option for future field types.

Claude Opus 4.5 and Claude Opus 4.6 both have a tendency to overengineer. It shows up as extra files, unnecessary abstractions, or flexibility that nobody requested. The remedy is specific guidance in the prompt that keeps solutions minimal. Anthropic's sample prompt for this opens as follows:

```text
Avoid over-engineering. Only make changes that are directly requested or clearly
necessary. Keep solutions simple and focused:
```

The sample continues with concrete rules in four areas: scope, documentation, defensive coding, and abstractions. The booking app's developer would add this guidance to the agent's prompt upon seeing oversized changes like this one.